**Why did one user stop getting config updates?**

*A teammate's Claude Desktop chats fine, but she isn't picking up anything I change in the Enterprise Admin Console and she's missing from usage analytics. What could do that?*

An expired Claude sign-in fits those symptoms. In Claude Desktop 3P managed from the console, the sign-in expires roughly once a month, and the app prompts for a new one the next time it launches.

If the app is already running when that happens, it holds on to the settings it has and conversations carry on. Two things stop until the user signs back in: downloading configuration changes and reporting usage analytics. Ask her to sign in again.